**`BetaGoogleManagedStorageRegionFailed`**

`BetaGoogleManagedStorageRegionFailed` is the customer-owned storage status with `type: "failed"` in the Claude API's Google-managed data controls, which are in beta and apply to Claude on Google Cloud's Agent Platform. A region has this status when it stopped retrying verification before the configured Cloud Storage bucket passed. Its `failed_checks` array lists the checks that the last reported verification attempt failed. The object also has `effective_bucket`, which is the previous bucket when the failed one was a replacement, and `null` when the region applies no bucket.